**New to the Agent SDK. With several messages going into one session, how can I tell that Claude finished a reply, and whether it went okay?**

Watch for the result message. In a streaming-input session, which stays open for multiple messages, Claude closes every response with one. Its `subtype` field tells you how that response ended, with values such as `success` or `error_during_execution`.

In TypeScript, check the message type inside your `for await` loop over `query()`:

```typescript
if (message.type === "result") {
  console.log(message.subtype);
}
```

In Python, the same message arrives as a `ResultMessage` from `receive_response()` on the `ClaudeSDKClient`:

```python
if isinstance(message, ResultMessage):
    print(message.subtype)
```